**Product wants a "summarize this document" button in our web app. Finance wants it on Claude API batch pricing. Who wins?**

Product does, if a person is waiting on the result. Batch processing on the Claude API is asynchronous: you submit requests and the results arrive later, within a 24-hour window. That window is an expiry, not a service-level agreement, so it gives you no delivery time to promise a user who just clicked a button. Keep the button on synchronous requests. Finance can still have the 50% batch discount on work nobody is waiting for, such as a scheduled job or a backfill that summarizes the existing document archive.